**Q: We're a small crew with no Gusto and no QuickBooks Payroll hooked up. I snap a photo of the paper timesheet every week. I'm guessing payroll-prep can still work with that?**

You guessed right. Without either connection, the payroll-prep skill in Anthropic's small-business plugin takes an uploaded spreadsheet or CSV, and it describes this as a fully supported path. It notes that many small crews still run on a paper timesheet photographed at the end of the week, and that works too. What you get is a validated run sheet, which you key into your payroll provider yourself. The skill counts that run sheet as a complete outcome.